**How is the Zoom Video SDK for Web organized? I'm looking at the Zoom plugin for Claude and can't tell where to start.**

Start from the top of a three-level hierarchy. The Zoom plugin, a partner-built Claude plugin in Anthropic's knowledge-work-plugins GitHub repository, carries an API reference for the Zoom Video SDK for Web inside its video-sdk skill, and that reference lays the SDK out this way:

```
ZoomVideo (module)
  └── VideoClient (singleton)
      ├── Stream (media operations)
      └── Feature Clients (chat, recording, etc.)
```

The `ZoomVideo` module sits at the root. Below it is one `VideoClient`, a singleton. From the client you reach the `Stream`, which handles media operations, and the feature clients for chat, recording and other capabilities.